# Runbook: giving a workspace its encryption key with the Anthropic Terraform provider

**Before you start.** This operation can't be undone. After attachment, the key can't be detached from the workspace or replaced, and the way to use another key is to create a new workspace with it.

**Step 1. Grant access.** Anthropic needs access to the key before the key is attached.

**Step 2. Review `provider_config`.** The key is declared as an `anthropic_external_key` resource. Its `provider_config` can't be changed once any workspace uses it, so confirm the values now.

**Step 3. Read the provider block.** The platform that the block uses selects the procedure. Where the key is stored has no bearing on the choice.

**Step 4. Attach.** Follow the one entry that matches your platform.

- *Claude API:* Apply the `anthropic_external_key` resource alone, and validate the key. Then set `external_key_id` on the `anthropic_workspace`.
- *Claude Platform on AWS:* Declare the `anthropic_external_key` resource and set `external_key_id` on an `anthropic_workspace`. The key is checked as part of attaching it.
- *Claude Models on Google Cloud (Anthropic managed):* Apply the `anthropic_external_key` resource in Terraform. Verify the key and attach it to the workspace in the Claude Console.

**Step 5. Guard the workspace.** If a mistaken plan must never archive this workspace, add `lifecycle { prevent_destroy = true }` to its resource block. Should Terraform later need to stop managing the workspace, use a `removed` block with `lifecycle { destroy = false }`, which releases it without archiving it.